Before each quarterly meeting, a junior investor spends days gathering a startup's documents, chat updates and news on its rivals, then checks what changed since last time. He wants to know whether other firms have automated that preparation.

Airtree, a venture firm, built such a workflow with Claude Cowork, according to Anthropic's post of April 9, 2026. Its board prep workflow pulls from three places: a portfolio company's Drive, Slack updates and competitor news. The material is then cross-referenced against the previous prep. That last step matches the investor's habit of comparing against the prior quarter. To mirror Airtree's setup, he would have Claude Cowork draw on the same kinds of inputs and include the earlier prep for comparison.